To notice when a person has expanded Claude's access by hand, have your automation compare each Claude Tag Bundle's domains, credentials, plugins, and repositories with the values it applied. A Bundle is what grants Claude access to things such as repositories. Expect this check to miss some changes. It is worth running in a Claude Enterprise organization on the beta Claude Tag API because certain Bundle edits remain permitted under Claude Tag read-only mode.